**Undoing a sideload of the Claude Office add-in**

Removing a sideloaded manifest mirrors installing it, because the installed entry is named by the add-in's `<Id>`. The inverse command is `clear-addin-cache.{sh,ps1} --id <GUID> --apply`, and its precise form is printed when the install finishes. Removal is destructive, which is why `clear-addin-cache` performs only a dry-run unless told to apply. Installation is additive and idempotent, so it needs no such guard and runs straight away. The installers with that direct behavior are `sideload-addin.sh` and `sideload-addin.ps1` in Anthropic's claude-for-msft-365-install plugin.